**Q: What has to be in my Python request so Claude Fable 5.1 accepts system messages that clear on the next user turn?**

Those are turn-scoped system messages, `role: "system"` entries with `clear_at: "next_user_message"`, and they are in beta. With the Anthropic Python SDK, you call `client.beta.messages.create(...)` and pass the beta header's name in the `betas` list, next to the model, token limit, tools and messages:

```python
import anthropic

client = anthropic.Anthropic()

response = client.beta.messages.create(
    model="claude-fable-5-1",
    max_tokens=16000,
    betas=["mid-conversation-system-clear-at-2026-08-21"],
    tools=tools,
    messages=messages,
)
```

Here `tools` is your list of tool definitions and `messages` is the conversation so far. In an agent loop this call runs on every pass, so each request carries the header.